Inside a library consortium's engineering group, someone is wiring a language model into an internal help bot that answers colleagues' questions about building on Claude Platform. Her first attempt was a hand-typed list of documentation links, saved in a text file for the model to read. The list has gaps, and nobody wants to own it.

Claude Platform already publishes a file for this role. It is called llms.txt, and it is an index of the documentation optimized for LLMs (large language models). The file is served at this address:

```
https://platform.claude.com/llms.txt
```

She can retire the hand-typed list and have the help bot read llms.txt. The file is an index of the documentation, so it suits her goal of giving a model a map of the Claude Platform docs. Anthropic lists it among its resources for AI ingestion.